A logistics analyst notices that when Claude runs a command in a chat to check the time, the answer is hours away from his wall clock. A task running on his laptop shows the local time he expects. His company uses Claude Desktop on 3P.

That pattern matches the managed-configuration key `locationMetadataEnabled` being off. The key allows Claude to use the time zone as coarse location metadata, and without it Claude isn't told the user's time zone. Commands that Claude runs in a chat then go by UTC. A task or Code session on the user's computer is different, because it still goes by that computer's clock.

If the administrator set the key to `false`, the analyst can't turn it on himself. The key is on for any deployment that doesn't set `false`.